`block_binding` is a setting inside the `thinking` field that can make Claude Opus 5.6 drop thinking blocks failing the prefix check, the test that `system`, `tools`, and earlier messages are unchanged. It sits next to any `display` setting and goes with the header `anthropic-beta: thinking-binding-controls-2026-08-01`. Both are sent on each of the conversation's remaining requests.

```json
{
  "thinking": {
    "type": "adaptive",
    "block_binding": { "prefix_mismatch_behavior": "drop_block" }
  }
}
```